Each model you use, apart from Claude Fable, gets a check before the retention mode changes in an AWS account being prepared for Amazon Bedrock zero data retention (ZDR) for your customers. AWS's data retention guide gives the request under the heading "Check a model's effective mode and allowed modes". Direct it to the right place, because just one endpoint supports it, and that endpoint is `bedrock-mantle`.